HTML full of quoted attributes and line breaks exposes a flaw in a newsletter designer's error handling. When a streamed template argument fails to parse, the Python backend pastes the raw text between `{"INVALID_JSON": "` and `"}`, and the report itself comes out malformed.

Fine-grained tool streaming on the Claude API (`eager_input_streaming: true`) can deliver invalid JSON, which the app reports in a `tool_result` block using that single-key wrapper. The wrapper should be built with a JSON library, not by concatenating strings, so quotes and other special characters in the invalid input are escaped correctly:

```python
import json

def invalid_input_result(tool_use_id, raw_input):
    return {
        "type": "tool_result",
        "tool_use_id": tool_use_id,
        "is_error": True,
        "content": json.dumps({"INVALID_JSON": raw_input}),
    }
```

Here `json.dumps` handles both the escaping and the serialization to a string. This report is not sent for a strict tool call whose block stays open; that call is omitted from the next request.